A bid-writing tool for construction tenders pushes about 100 million input tokens and 10 million output tokens a month through Claude Fable 5. The founder wants to spend less, but only if huge tender packs still fit and long drafts still come back whole.

Claude Fable 5.2, the current Fable model, meets both conditions. It matches Claude Fable 5 on the 1M-token context window, the 128K maximum output, adaptive thinking that is always on (the model decides how much to think), and a default effort of `high` on the Claude API. Its base price is $8 input and $40 output per million tokens, against $10 and $50. The monthly bill falls from $1,500 to $1,200. Its reliable knowledge cutoff is also later, June 2026 compared with January 2026. Anthropic's migration guide lists what changes between the two.